An application whose Model Context Protocol (MCP) server offers one tool to start a job, another for its status and a third for its result depends on the agent to call them as the server intends, and it has no way to know that this will happen. Whether the agent polls in the first place comes down to prompt engineering. SEP-1686, created on 2025-10-20, argued that this arrangement costs more than necessary and behaves inconsistently, and it called the pattern agent-driven polling.